A startup founder approves one edit to her pitch proposal, types a short remark under it, and asks how the remark will appear in the instructions she copies out. The `updatePrompt()` function in the playground plugin's document-critique template (Anthropic's claude-plugins-official GitHub repository) decides that. It shows a placeholder when there are no approved suggestions and no comments. Otherwise it builds the prompt like this:

```javascript
let prompt = 'Please update [DOCUMENT] with the following changes:\n\n';

if (approved.length > 0) {
  prompt += '## Approved Improvements\n\n';
  for (const s of approved) {
    prompt += `**${s.lineRef}:** ${s.suggestion}`;
    if (s.userComment?.trim()) {
      prompt += `\n  → User note: ${s.userComment.trim()}`;
    }
    prompt += '\n\n';
  }
}
```

Each approved item appears under "## Approved Improvements" as its line reference, `lineRef`, in bold, followed by the suggestion text. Her remark follows on the next line after "→ User note:", trimmed, and that line is added only when a comment exists.